**Five documentation principles for slash commands**

The command-development skill of the plugin-dev plugin lists five principles for documenting Claude Code slash commands. "Write for your future self" means assuming you will forget details. "Examples before explanations" means show, then tell. "Progressive disclosure" puts basic information first while keeping details available. "Keep it current" calls for updating the docs when the code changes. "Test your docs" asks the author to verify that examples actually work.